**`identity_settings_changed` beyond inference settings**

`identity_settings_changed`, an optional array on the Compliance API's `claude_desktop_deployment_configuration_updated` activity (`GET /v1/compliance/activities`), is not limited to the inference settings of the Claude Desktop deployment configuration. It also covers which preset a managed MCP server is, that server's search provider, tenant, client, cloud and scope, and the claude.ai import client id. Entries are setting paths without values, as in this excerpt, where `<server name>` stands for the managed server's name:

```json
{
  "identity_settings_changed": [
    "mcp.managedServers[\"<server name>\"].tenantId",
    "claudeAiImport.oauthClientId"
  ]
}
```